Whether content annotations apply to tool results and resources in the Model Context Protocol (MCP) is a question with two possible answers on the roadmap: they apply, or they get deprecated should they prove not useful. The roadmap files this question under primitive annotations and hands the decision to the MCP Core Primitives Working Group.